**I spotted `AllowOnChatsAndSessions` in the C# SDK. What does it tell me, and which key reads it?**

It shows whether members can add that tag to their Claude chats and sessions: when it's `true`, they can. The field comes from List Project Tag Keys, where the API name is `allow_on_chats_and_sessions`. C# and Go spell it `AllowOnChatsAndSessions`, and Java and PHP spell it `allowOnChatsAndSessions`.

List Project Tag Keys takes an Enterprise Admin API key with the `read:project_tags` scope. The field is useful alongside the usage and cost reports by tag (beta, header `analytics-usage-cost-2026-08-24`), which include chat and session tags when you group or filter under `claude_apps` in place of `claude_project`.